**What happens to the personal account after the move**

Owen, a sales manager, intends to move his personal Claude account into his company's Team organization today and log back into the old account next month to collect leftovers.

He has to collect them first. When a move to a Team or Enterprise organization finishes, the personal account closes, and he can no longer open it or export from it. For people who subscribed through the Apple App Store, the closure comes a few weeks later.

Anything left behind is deleted along with the account, per Anthropic's data retention practices. That includes Claude Docs, other artifacts that didn't move, custom skills, and Cowork tasks in the cloud. Before clicking "Move now," Owen should export his docs, download his skills, download files from cloud Cowork tasks, and download a data export if he wants a copy of his chats.